An administrator who restricts providers and wants Claude Code to reach Claude through another host has to fix that host in managed settings. The variable naming the host, for example `ANTHROPIC_BASE_URL`, goes in a managed `env` block, and the session's value must match this pin. For the URL of a gateway sign-in there is a second way to pin: `forceLoginGatewayUrl`, provided it is set in the machine's own managed settings. Both rules come from `allowedProviders` (Claude Code v2.1.285 or later), where sessions sent to another host fall under the `"customEndpoint"` entry.